On Microsoft Foundry, fetching a webpage or PDF with Claude is listed as available in one way, whichever hosting the deployment uses. Anthropic-hosted and Azure-hosted deployments each show the web fetch tool for all models, and neither shows Managed Agents. The listed path is a `web_fetch` tool added to `tools` in a Messages API request, restricted to `web_fetch_20250910` when the host is Azure.